A `Host` header set for a plugin download is dropped by Claude Code if the plugin's entry sits in project, local or `--add-dir` settings, as are other request-routing and client-identity headers. The case arises with inline marketplaces (the `settings` source type in `extraKnownMarketplaces`) whose plugin uses an `archive` source and needs authentication. From Claude Code v2.1.238, such a plugin's entry can carry fixed values or name a command that prints short-lived values. The fields are `headers` for the first and `headersHelper` for the second.